**I'm writing a parser for the eligibility list versions response. What fields will each item have?**

In the Claude API's beta List Eligibility Lists endpoint (`GET /v1/user_profiles/eligibility_lists`, open only to platforms Anthropic has approved), `data` is an array of `BetaEligibilityList` objects with five fields:

- `type`: always `"eligibility_list"`.
- `id`: unique to the version, prefixed `elst_`.
- `created_at`: when Anthropic published the version, in RFC 3339 format.
- `file`: the length and hash of the version's file.
- `policy`: the policy attestation key that names the version's list.

```json
{
  "id": "elst_011CZkZEw1jJdr7oATSiWoB2",
  "created_at": "2026-11-20T17:00:00Z",
  "file": {
    "sha256": "9f86d081884c7d659a2feaa0c55ad015a3bf4f1b2b0b822cd15d6c15b0f00a08",
    "size_bytes": 5641440
  },
  "policy": "efs_edc_20261119",
  "type": "eligibility_list"
}
```